**Nothing failed on Helm, but tunnel setup has to run**

Sometimes a fix asks for setup again even though the first Helm install of a Claude Enterprise MCP tunnel succeeded and no upgrade failed. There is no uninstall in this situation; you apply the change to the release that is already installed. If you supplied your own certificate authority (CA), the command takes an extra argument to make setup run. That argument is `--set setup.force=true`, and its position is after `-f values.yaml`.